**If Claude controls the mouse, who takes the screenshot and uploads it?**

*My mental model was a live session between Anthropic's servers and my machine, with frames flowing automatically.*

Your application takes it and sends it. With the computer use tool on the Claude API, Claude never connects to the computing environment directly, so there is no live session between the two. Your code is the go-between, and it does four jobs. It receives Claude's tool use requests from the API response. It translates each request into an action in the environment you run. It captures whatever the action produced, such as a screenshot or a command's output. Finally, it returns those results to Claude in the next request. A `screenshot` call from `computer_toolset_20260801` yields an image only because your program captured one and sent it back.